**Q: Quick sanity check before I write my outputs. In the Anthropic provider's Claude Tag workspaces data source, the parent channel level seems to reuse the field name `slack_channel_id` rather than having its own name. Have I got that right?**

Yes. In `anthropic_beta_claude_tag_slack_workspaces`, a data source of the Anthropic Terraform provider, the `slack_parent_channel` level has exactly one read-only string, `slack_channel_id`. At that level the value is the parent channel's identifier, and it starts with `slch_`. The same shape appears under `items.sources.environment_id`, `items.sources.guest_policy` and `items.sources.instructions`, which report the settings level or levels behind the environment, the guest policy and the instructions. Because `slack_channel` uses the same field name, the enclosing attribute tells you whether the identifier belongs to a channel or to a parent channel.